A tie appeared where the averages predicted a gap. Anthropic put the break-even between the Claude API's 5-minute and 1-hour prompt cache settings at about 3% of turns paused, yet at 5% the two cost the same on Claude Sonnet 5 and almost the same on Claude Opus 5.5. For Claude Sonnet 5 the explanation was where that random draw's pauses landed, at points when little context was cached. The number of pauses is only part of their cost under the 5-minute cache; the other part is the size of the cached prefix.